# Postmortem: a Python script passed the wrong kind of Bedrock model ID

**Summary.** A Python script calling Claude Opus 4.6 on Amazon Bedrock's `bedrock-runtime` endpoint failed with HTTP 400. The message said that invocation with on-demand throughput wasn't supported and asked for the ID or ARN of an inference profile.

**How the ID was chosen.** The developer had listed Claude models with Boto3, the AWS SDK for Python:

```python
import boto3

bedrock = boto3.client(service_name="bedrock")
response = bedrock.list_foundation_models(byProvider="anthropic")

for summary in response["modelSummaries"]:
    print(summary["modelId"])
```

They then copied a printed value straight into the `model` argument.

**Cause.** `list_foundation_models` yields base model IDs, such as `anthropic.claude-opus-4-6-v1`. In most AWS regions, a base ID with no prefix fails with a 400 error. Requests need an inference profile ID: a prefix that sets routing, a period, and the base ID.

**Finding the right value.** The AWS CLI prints the inference profile IDs callable from one region. Change `us-west-2` to your own:

```bash
aws bedrock list-inference-profiles --region us-west-2
```

**Corrected call.**

```python
from anthropic import AnthropicBedrock

client = AnthropicBedrock(aws_region="us-west-2")

message = client.messages.create(
    model="global.anthropic.claude-opus-4-6-v1",
    max_tokens=256,
    messages=[{"role": "user", "content": "Hello, world"}],
)
print(message.content)
```

With no keys passed, `AnthropicBedrock` uses the default AWS credential providers, such as `~/.aws/credentials` or the `AWS_ACCESS_KEY_ID` and `AWS_SECRET_ACCESS_KEY` variables. It also accepts `aws_access_key`, `aws_secret_key` and, for temporary credentials, `aws_session_token`.

**Follow-up.** The team pinned the SDK with `pip install -U "anthropic[bedrock]<2"`. The latest SDK sends API version `2026-10-21` by default, which models numbered 4.6 or lower don't support on Bedrock and which can also produce a 400 error.